**What a group lookup returns**

Before approving a pull request, Tomasz, who reviews infrastructure changes for a university research lab, wants to know which details a colleague's configuration can read about one of the lab's Anthropic access groups.

The colleague used `anthropic_beta_rbac_group`, a data source in the public beta Anthropic Terraform provider that reads an RBAC (role-based access control) Group. Given a group's `rbac_group_id`, it exposes six read-only attributes:

- `created_at`: when the group was created.
- `id`: the group's ID.
- `name`: the group's name.
- `role_ids`: the RBAC Role IDs attached to the group.
- `source_type`: how the group was created.
- `updated_at`: when the group was last updated.

Since all six are read-only, the configuration can refer to them but cannot set them. Tomasz checks each attribute the pull request references against this list.